**Q: The plugin's `content_scan` says `pass`, so the version an admin just saved in claude.ai must be clean, right?**

Not necessarily. If that version is waiting, meaning it is stored while the served version stays unchanged pending its scan, the `content_scan` on the plugin object does not describe it. The plugin's `updated_at` is no better a signal, since storing a waiting version might not change it. To see the state of the waiting version in the Claude Enterprise Plugins API, retrieve the version itself with `GET /v1/organizations/plugins/{plugin_id}/versions/{version}` and read its own `content_scan`. The waiting version is normally the plugin's newest, the one that `latest_version_id` points to.